Hovering over a point without clicking it is the only use that the Claude Messages API describes for its cursor-moving tool. In any other case, the tool's description says to use a click action directly; `left_click`, for example, clicks at a specified pixel coordinate itself. The hover tool takes an (x, y) pixel coordinate and moves the cursor there. It is `mouse_move` in the `computer` toolset, with input type `ComputerMouseMoveInput`.

```
input: ComputerMouseMoveInput
name: "mouse_move"
toolset_name: "computer"
```